# Recipe: a fail-closed approval gate for a TypeScript desktop agent

The beta computer toolset in the Anthropic TypeScript SDK passes `confirm` a tool name and its input. The screen isn't included, so the effect of a click at a given point is unknown to your code. This recipe therefore approves only tools with no effect on the desktop and asks a person about the rest.

`askUser` and `shown` are your helpers for prompting a person and displaying the input. `MyBrowser` and `MyDesktop` are your drivers, and `urlPolicy` is your URL check.

```typescript
import type { BetaComputerConfirmContext } from "@anthropic-ai/sdk/helpers/beta/toolsets";

const NO_EFFECT = new Set(["screenshot", "zoom", "cursor_position", "wait"]);

async function confirm(ctx: BetaComputerConfirmContext): Promise<boolean> {
  if (NO_EFFECT.has(ctx.member)) {
    return true;
  }
  return askUser(`Allow the "${ctx.member}" tool with this input?\n${shown(ctx.input)}`);
}

const browser = new MyBrowser(backend, { urlPolicy });
const desktop = new MyDesktop(display, { confirm });
try {
  const runner = client.beta.messages.toolRunner({
    model: "claude-opus-5-6",
    max_tokens: 1024,
    tools: [browser, desktop],
    messages: [{ role: "user", content: "Put the example.com heading in the editor." }],
    stream: true,
    runToolsEagerly: true
  });
  for await (const stream of runner) {
    console.log(await stream.finalMessage());
  }
} finally {
  await Promise.all([browser.close(), desktop.close()]);
}
```

The runner drives Claude Opus 5.6 with both toolsets, and `finally` releases both instances.

Two gaps remain. Should you add `confirm` to the browser toolset, its approvals reflect the last state report; the page can move on afterward, and the SDK runs the call without rechecking. Also, approving `screenshot` and `zoom` says nothing about image size. The SDK leaves computer toolset images as your driver produced them, and the API refuses any that exceed the model's limits, so `MyDesktop` has to size them.